**I want to show tool arguments filling in as Claude streams them. Must I write my own incomplete-JSON parser?**

*Been doing this a while, and I'd rather not hand-roll bracket balancing.*

You don't need to. The Claude Messages API streams a `tool_use` block's input as `input_json_delta` events holding partial JSON strings, and there are ready ways to turn them into data:

- Accumulate the strings and parse the JSON once the block's `content_block_stop` event arrives.
- Use a library such as Pydantic, which can do partial JSON parsing.
- Use the streaming helpers in Anthropic's SDK.

For a live display, the helpers in the Python and TypeScript SDKs fit best, because they expose the parsed `input` incrementally as it streams. One exception affects the first option: with a strict tool call, the block can stay open with no `content_block_stop`. Run tools only when the stop reason is `tool_use`.